**Members and identifiers in connector entries**

A user ID, a name and an email address accompany every member mentioned in a response from the Admin API's Connectors API, which is in beta for Claude Enterprise and unavailable under HIPAA readiness. Following an entry to a more specific path takes care, because two identifiers are in play. A connector's `id` is what goes in `{connector_id}`. For a request or a block, take its `directory_connector.id` and use it as `{directory_connector_id}`.